**Keeping cache hits in a Claude app that uses tools and pictures**

An application that calls tools and analyzes images can still reuse stored prompt prefixes on the Claude API, whichever active Claude model it runs on. The feature that allows this is prompt caching, which works alongside tool use and vision. Consistency between requests matters here: if one request has images and the next has none, or the reverse, the cache breaks. Editing the tool use settings breaks it too.